**Q: I figured I could set `status = "active"` and `include_archived = true` together on `anthropic_beta_deployments` to get active plus archived deployments. That works, doesn't it?**

No. On this data source of the Anthropic Terraform provider, `status` and `include_archived` cannot be combined, so you have to choose one. The `status` argument filters Claude Managed Agents deployments by `active` or `paused`, and leaving it out returns both kinds. `include_archived` is a Boolean that adds archived deployments when true. Its default is false, which excludes them. To see archived deployments, drop `status` and set only the Boolean:

```hcl
data "anthropic_beta_deployments" "with_archived" {
  include_archived = true
}
```